A 401 error greets the developer of a podcast-independent radio playlist tool on first deployment. The server does have the key exported, but under a variable name that the developer made up.

The Anthropic Java SDK looks for specific names when the client is created with `fromEnv()`, and the Claude API answers 401 when a client has no credential. Three environment variables are recognized:

- `ANTHROPIC_API_KEY` holds the API key.
- `ANTHROPIC_AUTH_TOKEN` holds an auth token.
- `ANTHROPIC_BASE_URL` holds the base URL, which defaults to `https://api.anthropic.com`.

Renaming the variable to `ANTHROPIC_API_KEY` lets this line find the key:

```java
AnthropicClient client = AnthropicOkHttpClient.fromEnv();
```

One thing to check if a value seems ignored: the matching Java system property (`anthropic.apiKey`, `anthropic.authToken` or `anthropic.baseUrl`) takes precedence over its environment variable.